**Q: Tool names for rendering, templates and workflows in the Orshot connector for Claude?**

The Orshot connector, which lets Claude work with Orshot's template-based image, PDF and video generation, prefixes these tools with `orshot_`. The ones its Claude marketplace listing shows for rendering, templates and workflows include:

```
orshot_batch_render
orshot_batch_render_template
orshot_create_template_design
orshot_duplicate_template
orshot_create_template_folder
orshot_create_workflow
orshot_create_dynamic_url
orshot_configure_embed
```

Going by their names, the first two cover batch rendering, and the next three cover designing a template, duplicating one and creating a folder for templates. The sixth creates a workflow, and the last two deal with dynamic URLs and embeds.